**Reading session counters and gauges from the runner's `/metrics` endpoint**

A Claude Code self-hosted runner (public beta for Team and Enterprise plans) running with `--capacity` greater than one can publish the counters and gauges of each session's child process on its own `/metrics` endpoint, next to its own series. Two kinds of metric are left out: histograms, and any child metric whose name would clash with the runner's prefix. Enabling this takes two variables:

```text
OTEL_METRICS_EXPORTER=prometheus
CLAUDE_CODE_ENABLE_TELEMETRY=1
```

The first goes on the runner host. The second must reach the session's environment, for example through the wrapper script or by inheritance from the runner's environment.